Twenty-three tools, each carrying the prefix `pitchbook_`, make up the toolset that brings PitchBook's private capital market intelligence into Claude. For search, the set includes `pitchbook_search` and `pitchbook_search_document_titles`, and for profiles it includes `pitchbook_get_profile`. All 23 names appear on the Claude marketplace listing for PitchBook Premium, which PitchBook clients use through PitchBook's MCP (Model Context Protocol) server.